**Q: If I run the support-desk evals from the single agent loop kit, I can point `/claude-api hillclimb` at the results with no conversion step, right?**

Right. The eval runner in the support-desk example of the single agent loop kit (GitHub repository anthropics/single-agent-loop-kit) writes the same results layout that the Claude Code command `/claude-api build-eval` uses. Because the layouts match, `/claude-api hillclimb` and its report work on the runner's output directly. The example lives in `examples/support-desk` and is a small support agent with a router and six subagents. In the kit's workflow, `/claude-api hillclimb` tunes a skill or tool description when folding a subagent into the main agent comes up short.